The Midnight Galaxy theme in the theme-factory skill, from Anthropic's anthropics/skills GitHub repository, comes with a list of contexts it suits best. Under the heading "Best Used For", the theme file names five: the entertainment industry, gaming presentations, nightlife venues, luxury brands and creative agencies. The theme itself is described as dramatic and cosmic, with deep purples and mystical tones.